A PayPal refund appears as a negative transaction in the settlement report, according to the gotchas reference of the month-end-prep skill in Anthropic's small-business plugin. Its counterpart in QuickBooks is a credit memo, not a deposit. Treating the refund as an unmatched outflow is a mistake, the reference says, because it flags a legitimate refund as a problem during month-end close.